**Q: How do I let the Claude Office add-in call a Foundry resource directly with no key?**

A: The claude-for-msft-365-install plugin calls this path "Foundry direct, keyless", and it applies when the manifest has `gateway_auth_source=entra` plus `azure_resource_name`. In your own Entra app, add the delegated Azure Cognitive Services permission `user_impersonation` and grant admin consent. In the manifest, set this scope:

```
entra_scope=https://cognitiveservices.azure.com/.default
```

Each user must also receive the **Cognitive Services User** role on the Foundry resource, through *Access control (IAM)* in the Azure Portal. Skip *Expose an API* and leave `accessTokenAcceptedVersion` alone, since neither applies here. The token is audienced to Azure's `https://cognitiveservices.azure.com`, not to your own app.